**What can a web page actually do to my agent?** *I'm new to this. Claude only reads pages through the browser toolset, so where is the risk?*

Reading is where the risk comes from. With the browser toolset (beta, in Anthropic's Python and TypeScript SDKs), the next action of a supported model such as `claude-opus-5-6` depends on the pages it has read. A page, or text that someone injected into a page, can attempt to do three things: reach your internal services, pull files off the host, or trigger actions with real effects. Your driver, the code that operates the browser for Claude, carries out the calls that pass the SDK's checks. Put safety measures in place, such as a URL policy and an isolated browser host, before you use anything but a throwaway browser.